# Runbook: removing a subagent that is no longer needed

**Scope.** Multiagent sessions in Claude Managed Agents (beta), operated through the Python SDK. Each subagent works in a child session thread, and a session holds at most 25 child threads at a time, idle ones included.

**When to use it.** Archiving is optional. Do it when you want a thread's place under that limit back.

**Step 1: rule out workflow run threads.** A thread with a `workflow_run_id` belongs to a workflow run. The server archives those on its own, your client cannot archive them while the run is open, and they are exempt from the limit anyway. An interrupt that names one stops nothing.

**Step 2: find the thread's state.** The primary thread's stream (the session-level event stream) reports it:

| Latest event | Meaning | Action |
| --- | --- | --- |
| `session.thread_status_running` | Activity began | Interrupt, then archive |
| `session.thread_status_idle` | The agent awaits input; `stop_reason` says why | Archive |
| `session.thread_status_terminated` | No more input is accepted | The thread has already ended |

Only an `idle` thread can be archived. One that is blocked on `requires_action` qualifies without an interrupt.

**Step 3: interrupt a running thread.** Keep `session_thread_id` in the event, since leaving it out interrupts all non-archived threads, the primary among them.

```python
client.beta.sessions.events.send(
    session.id,
    events=[{"type": "user.interrupt", "session_thread_id": thread.id}],
)
```

An interrupted child does not send its end-of-turn report. If the primary thread's agent is waiting on it, that agent starts no new turn until something else reaches it, such as a `user.message`.

**Step 4: archive.**

```python
archived = client.beta.sessions.threads.archive(thread.id, session_id=session.id)
print(archived.status, archived.archived_at)
```

Being archived is one cause of `session.thread_status_terminated`. Others include an unrecoverable error and, for an advisor thread, the end of its consultation.